After an hour of clicking through the Claude Console, the backend developer of a restaurant reservation bot still can't find the switch for the enterprise safeguards her manager asked her to turn on. The bot calls Claude through Amazon Bedrock, and that explains the empty search.

The feature she wants is Enterprise Frontier Safeguards (EFS). For Amazon Bedrock, an organization requests access to EFS from AWS and configures it through AWS, with no step in the Claude Console. She should close the Console and follow AWS's setup guide at https://docs.aws.amazon.com/bedrock/latest/userguide/anthropic-efs-enterprise-data-controls.html.

EFS on Bedrock is in beta, and it goes live only after the organization connects its own Amazon S3 bucket, whatever status Bedrock displays. It must not carry protected health information (PHI), and it is not currently available on Bedrock to a company that has a Business Associate Agreement with Anthropic.